Coordinator-to-subagent messages carry no client intent under the `auto` tool permission of Claude Managed Agents (beta). The coordinator is the agent that delegates work in a multiagent session, and what it writes to a subagent does not count as the client speaking. Nothing else in the subagent's thread counts either, as the client posts no messages there. The server can nonetheless read other text in the session, and that text can influence an `auto` decision, even toward allowing a call.